**`ccr_agent_created` arrives with a binding event**

`ccr_agent_created` marks the setup of a Slack channel or workspace in Claude Tag's Activity Feed events. A request that sets a channel up also records `ccr_agent_slack_binding_created`, which ties the channel to its Slack IDs. The pair is recorded even if the request to the beta Claude Tag API (Claude Enterprise only) returns a channel setup error, because that request set the channel up first.